**Q: New to this. How does the `ant` worker know which Managed Agents environment is mine, and how does it log in?**

Two settings cover it for a self-hosted Claude Managed Agents (beta) worker. `--environment-id` names the environment to poll for work, and `--environment-key` authenticates the worker with that environment.

Each flag has an environment variable equivalent, which you set yourself on the worker host: `ANTHROPIC_ENVIRONMENT_ID` and `ANTHROPIC_ENVIRONMENT_KEY`. With those exported, the flags can be left off:

```bash
export ANTHROPIC_ENVIRONMENT_ID="<your environment ID>"
export ANTHROPIC_ENVIRONMENT_KEY="<your environment key>"
ant beta:worker poll
```

The `poll` command then claims work items from that environment's queue and runs each session in process.